**Got the EFS CloudFormation file downloaded. I'd normally tweak the deploy command a bit. Anything I shouldn't touch?**

Run it as shown. For Enterprise Frontier Safeguards (EFS, in beta) customer-owned storage on Amazon S3, save the file in an empty folder and, from there, confirm that you're in the bucket's AWS account:

```bash
aws sts get-caller-identity
```

In the same terminal, run the deploy command from the Claude Console's **Connect storage** dialog, which already has your values. The stack name in particular must stay `anthropic-storage-<RoleDigest>`, because the template refuses any other name. `RoleDigest` is a 20-character value that the command already contains.